"Can we just flip our current Anthropic account over so the bill goes to AWS?" asks the CTO of a veterinary appointment app. The company has a first-party Claude API organization, and its staff also use Claude Enterprise, the claude.ai chat plan, procured through AWS Marketplace.

No such switch exists. Signing up for Claude Platform on AWS through the AWS Console always provisions a brand-new Anthropic organization tied to the AWS account. That organization stands apart from every organization the company already has with Anthropic, and the Claude Enterprise one bought through AWS Marketplace is no exception.

An existing organization, such as the first-party Claude API one, cannot be converted in place into a Claude Platform on AWS organization. The CTO should plan the move as a cutover instead: create the new organization by signing up in the AWS Console, then move the appointment app onto it.